**Is it fine to drop blank thinking blocks when I save chat history?**

*They hold no text, so I filter them out. Also, I'm about to change my tool definitions as part of migrating to Claude Sonnet 5.6. Can live conversations pick up the new tools?*

Both are risky. When a thinking block is sent back, the API checks that the system prompt, tools, and messages before it are unchanged, and on Claude Sonnet 5.6 a Messages API request that fails returns a "bound to a different conversation" 400 error by default. Omitting an empty thinking block from the history can fail that check, so keep those blocks. A change in an MCP server's tool list can fail it too. For your migration fix that alters tools, apply it in new conversations.